The webinar "How to control costs and show ROI for Claude Code on Google Cloud" proceeds in two steps. First, the presenters configure the Claude apps gateway on Google Cloud so that it governs spend and access. Second, they take the data that the gateway produces and show how to turn it into what the webinar calls "a business case that holds up under scrutiny." The session is technical and is offered on demand on claude.com.